**Style Guide: Naming, Describing and Finding Memory Stores**

This guide covers conventions for memory stores, the public beta feature of Claude Managed Agents that keeps small text documents available across sessions.

**Write `description` for the agent.** The text is handed to the model so that it knows what the store contains. A line such as "created in sprint 14" tells the agent nothing about the contents. A useful one states the subject matter:

```python
store = client.beta.memory_stores.create(
    name="Project Context",
    description="Report formatting rules and past decisions for this project.",
)
print(store.id)
```

The printed ID begins with `memstore_`.

**Spell the method the way each SDK does.** The casing differs by language, and Go uses a different verb:

| Language | Create call |
| --- | --- |
| Python | `client.beta.memory_stores.create(...)` |
| TypeScript | `client.beta.memoryStores.create({...})` |
| Go | `client.Beta.MemoryStores.New(ctx, ...)` |

**Leave the beta header alone on store calls.** Memory store requests run under `agent-memory-2026-07-22`, which the SDK sets. The `managed-agents-2026-04-01` header belongs on session calls, including the one that attaches a store. Sending the two together on a memory store request returns a 400.

**Revise a store with `update` and look it up with `retrieve`.** Stores also support `delete` and `archive`. An archived store can no longer be updated, and archiving is permanent.

**Narrow long listings.** The `list` method accepts `created_at_gte` and `created_at_lte` to select stores created within a time window, and `include_archived` to control whether archived stores appear.